To find out whether a company's chat, email or file storage can be searched, Claude is instructed to look at the MCP tools it has available. Every connected system corresponds to its own set of tools, so the presence of a system's tool prefix means it is connected and open to search. This detection rule comes from source-management, a skill in Anthropic's Enterprise Search plugin.